Two colleagues, Mei and Daniel, both start Claude Code cloud sessions in the same cloud environment. An API key for their ticketing service was stored on it last week. Daniel wonders if he needs his own copy, and how Claude knows which calls should carry the key.

The stored key is a network secret, an API key or token kept on an Anthropic-hosted cloud environment outside the session's VM. Anthropic's agent proxy decides by host: when a request's host matches one listed on the secret, such as `api.example.com`, the proxy attaches the secret. A few hosts, including GitHub and `api.anthropic.com`, never receive one.

Daniel needs no copy, because the secret applies to the environment's sessions regardless of who started them. Sessions can also read the key if the API repeats it in a response, so the stored key should be narrowly scoped.